**`output_config.format` and `thinking.type`: two prefill conflicts**

`output_config.format` requests structured outputs in the Claude Messages API, and `thinking.type` set to `enabled` requests extended thinking. On Claude 4.5 and earlier models, each clashes with a prefill, the developer-written `assistant` message that ends `messages`, but the symptoms differ.

| Set together with a prefill | Result |
| --- | --- |
| `output_config.format` | 400 error |
| `thinking.type` = `enabled` | No error; thinking is treated as off and no `thinking` block is returned |